# Lab notes: explaining an odd pattern of denials

**Setup.** A service on Claude Platform on AWS has an IAM allow for all Files API actions and all six user profile actions. The profile grant uses `Resource: "*"`, as it must, since those actions are account-scoped and a workspace ARN would not grant them. An administrator who wants to cut off file access adds a deny, also on `Resource: "*"`, for this pattern:

```text
aws-external-anthropic:*File
```

**Results.**

| Request | Action | Outcome |
| --- | --- | --- |
| `POST /v1/files` | `CreateFile` | Denied |
| `GET /v1/files` | `ListFiles` | Allowed |
| `POST /v1/user_profiles` | `CreateUserProfile` | Denied |
| `GET /v1/user_profiles` | `ListUserProfiles` | Allowed |
| `GET /v1/user_profiles/{id}` | `GetUserProfile` | Denied |
| `POST /v1/user_profiles/{id}` | `UpdateUserProfile` | Denied |
| `DELETE /v1/user_profiles/{id}` | `DeleteUserProfile` | Denied |
| `POST /v1/user_profiles/{id}/enrollment_url` | `CreateUserProfileEnrollmentUrl` | Allowed |

**Explanation.** Action matching in IAM is case-insensitive, so the pattern applies to any name whose final letters are "file". `CreateFile`, `GetFile` and `DeleteFile` qualify, as intended. The four denied profile actions qualify by accident, because "Profile" has the same ending. `ListFiles` ends in "files" and escapes, which leaves the service able to list files.

**Correction.** Replacing the pattern with explicit names blocks all four Files API actions and restores profile management:

```text
aws-external-anthropic:CreateFile
aws-external-anthropic:GetFile
aws-external-anthropic:ListFiles
aws-external-anthropic:DeleteFile
```

The same list is the right form for an allow that should cover only the Files API.